Under Linked billing (beta on the Claude API), `billing:attribution` names the permission an OAuth app holds to bill its customers, who pay for the product's Claude usage through their own Claude organizations. A developer grants the scope while creating the app in the Claude Console: in the section headed **What the app can do**, the option **Bill and link to organizations** must be selected.